`thinking: {"type": "disabled"}` has two failure conditions on Claude Opus 5. It returns a 400 error when effort, the token-spending level, is `xhigh` or `max`. It also returns a 400 error when combined with a per-message effort change, which switches levels mid-conversation. Omitting the `thinking` field (`Thinking` in C# and Go) avoids the error, and so does requesting adaptive thinking, as these Messages API fields do:

```json
"model": "claude-opus-5",
"thinking": {"type": "adaptive"},
"output_config": {"effort": "max"}
```